**What comes back after updating Compliance Settings**

After an organization enables the Compliance API with `POST /v1/organizations/compliance_settings` on the Claude API, a successful call answers with HTTP status 200 and a JSON body such as this one:

```json
{"state": {"type": "enabled"}, "type": "compliance_settings"}
```

The nested `state` reports whether the Compliance API is on, and it always uses the object form. This return value of the Update Compliance Settings endpoint is called an `OrganizationComplianceSettings` object.